**Which Claude Code feature handles MCP tools over the API's limit**

Someone whose MCP tools, the tools that MCP servers supply to Claude Code, go past the limit of the API should look at the configuration of tool search. Claude Code calls the Claude API for model responses, so a limit on the API side surfaces as a runtime message in the session. The wording that points to tool search is:

```
MCP tools exceed the API's limit
```